The last threshold compaction block in a Claude API conversation is where the preserved-thinking check on `messages` restarts. That check normally matches every message before a replayed `thinking` block against what produced the block, on models such as Claude Sonnet 5.5; messages ahead of the last threshold compaction block are ignored. The Python script `prefix_diff.py` follows the same rule and states when it compared from such a block. Client-side compaction is different: it rewrites earlier turns and counts as an edit.